# Decision guide: can a hosted identity platform serve Enterprise Managed Auth?

Suppose your Claude connector uses a hosted identity platform as its authorization server, and you want to support Enterprise Managed Auth (EMA). EMA is available on Claude Team and Enterprise plans and lets Claude connect an organization's users by presenting a signed JWT, called an identity assertion, with no consent screen. Put these questions to the platform before you commit.

**Does it support the JWT bearer grant (RFC 7523)?** The token endpoint must accept `urn:ietf:params:oauth:grant-type:jwt-bearer`. Without it, the platform can't take part.

**Will it advertise the grant?** Its RFC 8414 metadata needs entries like these:

```json
{
  "grant_types_supported": [
    "authorization_code",
    "refresh_token",
    "urn:ietf:params:oauth:grant-type:jwt-bearer"
  ],
  "authorization_grant_profiles_supported": [
    "urn:ietf:params:oauth:grant-profile:id-jag"
  ]
}
```

**Does it run every validation check on the assertion?** Those checks include confirming that `iss` is an issuer registered for the customer's workspace, verifying the signature with that issuer's keys, and validating `typ`, `aud`, `client_id`, `exp` and `jti`. Partial coverage is not enough.

**Can it trust an issuer URL that isn't the customer's identity provider?** Claude-issued assertions use a URL of the form `https://identity.anthropic.com/issuers/<issuer-id>`, so the platform has to be able to trust such an issuer.

**Does its token endpoint respond without redirecting?** Claude sends a `POST` with `Content-Type: application/x-www-form-urlencoded` and won't follow a redirect. Apart from client authentication, the body resembles:

```
grant_type=urn:ietf:params:oauth:grant-type:jwt-bearer&assertion=eyJhbGciOi...&client_id=your-registered-client-id&scope=read%20write&resource=https://mcp.example.com
```